**We have dozens of groups on Claude Enterprise. Can I script all of our spend limits instead of clicking through settings?**

Partly. The Admin API is built for Claude Enterprise organizations that manage limits across many groups, and it moves cost-control work into scripts. Typical uses are automating the review of limit-increase requests, flagging members who are close to their limits, and surfacing usage that is changing rapidly. It can read each member's effective limit and month-to-date spend, and it can set or clear a per-user override.

The broader limits are outside its reach. Group limits, seat-type limits, org-level limits and pooled group budgets (a budget shared by a group) are still configured in Organization settings, so your scripts handle individual exceptions while the structure stays in the settings pages.